Marisol runs the software side of a small bike-rental shop. She has written a Python function that checks how many bikes are free at a station, and she wants Claude on Amazon Bedrock to call it when customers ask. The function works, but nothing yet tells Claude which inputs to supply.

Her next step is to write a JSON schema for the tool. When building a tool for Claude on Amazon Bedrock, the schema comes right after creating the tool function. It tells Claude what arguments the function expects and how to use it properly. Marisol gives the tool a name and a description, which help Claude understand when to use it, and then describes each argument in detail. The configuration can look intimidating at first, but it is straightforward once she understands the process.